**Are the separate terms in the Verification Portal mandatory for every company with an external product, or is there a way around them?**

A company with no promptable offering has a choice. A promptable offering is a product where outside people prompt the model and receive open-ended responses. Without one, you can get supported Covered Models (the models that require data retention) under Legacy zero data retention in a product for outside users in two ways. You can accept the separate terms, which the portal offers after your Enterprise Frontier Safeguards (in beta) approval once an organization is set to **Customer use**. Or you can ask your account team or Anthropic support for the same access without the terms. Companies with a promptable offering can't take the second route. Choose before Finish setup.